**Q: If someone deletes a project in Canopy by accident, they can restore it later, the same as an archived one, can't they?**

No, the two actions differ. The Canopy build plan (`prompts/canopy/BUILD_PLAN.md` in Anthropic's archived repository `anthropics/riv2025-long-horizon-coding-agent-demo`) describes archiving a project as reversible. Deleting a project is irreversible and requires confirmation.

Both sit in a part of the JIRA-like app's project settings that the plan calls the danger zone. That area holds exactly three actions: archive project, delete project and export project data, with the export produced as JSON.